alt+p and option+p are the Claude Code shortcuts that version 2.0.65 added on December 11, 2025, for switching models while a prompt is being written. The key combination depended on the operating system: alt+p worked on Linux and Windows, and option+p was the equivalent on macOS.